**Git asks for an upstream after Claude Code opens a pull request**

When `git push` or `git pull` requests an upstream branch on a pull request that Claude is following up on, think before you set one. An upstream is recorded in git's settings, and a change there ends the watch, Claude's continuing work on the pull request in Claude Code. Spelling out the remote and branch, as in `git push origin <branch>`, avoids that. Git asks in the first place because `/ship` doesn't configure an upstream.